Fullstory MCP, the Fullstory connector for Claude, is described in its Claude marketplace listing as supplying "both halves of product investigation." The first half is analytics, which Claude uses to size a problem. The second half is session replay, which Claude uses to see why the problem happened. The listing introduces this pairing with the line "See what actually happened behind every number."